**The 5 MB line in Google Drive uploads**

Five megabytes decides how a file goes to Google Drive. Anything larger, or any transfer where network reliability matters, calls for the `resumable` mode. At 5 MB or less there are two more choices. Metadata plus content in a single request uses `multipart`, sent as `multipart/related` or `-F` form parts with JSON metadata first and content second. Bare content without metadata uses `media`, a `POST` or `PATCH` carrying a raw body and the file's `Content-Type`. The google-drive-api skill in Anthropic's claude-tag-plugins lists these as the Drive API v3 `uploadType` values on `https://www.googleapis.com/upload/drive/v3/files`.